**Q: Zoom Video SDK on Linux: sessions get created through `IZoomVideoSDKSession`, right?**

No. The Zoom plugin's Linux API reference (in the anthropics/knowledge-work-plugins repository) assigns session creation to `IZoomVideoSDK`, the main singleton object, which also covers callbacks and features. `IZoomVideoSDKSession` is described as the session information interface.

Three more classes complete the core group of the Zoom Video SDK for Linux. `IZoomVideoSDKDelegate` holds the event callbacks for session events, `IZoomVideoSDKUser` is the user object interface, and `IZoomVideoSDKUserHelper` is the helper for user management.